**Is this Slack channel missing a connection?**

When you are unsure which connections a Slack channel has for Claude, ask in that channel instead of guessing. Any connection that turns out to be missing is one an admin can add. The question to send to Claude Tag is `@Claude what can you access from this channel?` Recaps of threads and channels need none of these connections, because Slack history is their only input.